**Q: Since updating Claude Code, even read-only shell commands seem to go through a check in auto mode. Is that intended?**

Yes, under one condition. Auto mode uses a permission classifier to review actions, and that review can run on the server. Claude Code 2.1.281 changed auto mode so that, where the classifier review runs server-side, read-only shell commands and sandboxed shell commands also wait for that review. If the review flags one of these commands, the command is blocked. The 2.1.281 changelog ties this behavior specifically to setups in which the review happens server-side.